**When the native docs and the Unreal wrapper may differ**

Inputs and outputs of a modified wrapper method should be checked for differences from the native documentation when working with the Zoom Meeting SDK in Unreal. Here "wrapper" means the layer that exposes the SDK to an Unreal project, and the condition is that the method in question has been modified. The advice is the second of three Blueprint/C++ Guardrails in the Unreal join/start pattern, which ships with the Meeting SDK skill of the partner-built Zoom plugin in the anthropics/knowledge-work-plugins repository.